A no-code form builder has a dropdown where users choose a Claude model for a step that must return JSON in a fixed shape. The developer wants to offer only models that can do it.

The feature is structured outputs, which is stable on the Claude API. These models are listed as supported:

- Fable: `claude-fable-5-2`, `claude-fable-5-1`, `claude-fable-5`
- Mythos: `claude-mythos-5-2`, `claude-mythos-5-1`, `claude-mythos-5`, `claude-mythos-preview`
- Opus: `claude-opus-5-6`, `claude-opus-5-5`, `claude-opus-5`, `claude-opus-4-8`, `claude-opus-4-7`, `claude-opus-4-6`, `claude-opus-4-5-20251101`
- Sonnet: `claude-sonnet-5-6`, `claude-sonnet-5-5`, `claude-sonnet-5`, `claude-sonnet-4-6`
- Haiku: `claude-haiku-5-5`, `claude-haiku-4-5-20251001`

Two of the IDs carry a date suffix and should be copied exactly. The dropdown could also flag Claude 5.5 and earlier models, because some causes of schema mismatches differ on them.